Async tools errors in Claude Managed Agents, a beta feature that uses the header `managed-agents-2026-04-01`, belong to three stages of a session's life. The first stage is session creation, where the request fails with status 400. The second is sending a message, where the API can reject a `user.message` event. The third is the time while the session runs, and errors from this stage arrive as events on the session's stream, such as `session.error` or an error of type `model_request_failed_error`.